An org-wide installation of the Claude app on Slack Enterprise Grid changes what uninstalling from a single workspace does. If the Grid is connected to Claude and the org-wide installation includes that workspace, the uninstall might not delete the workspace's Claude Tag data on Anthropic's side. To have the data deleted, ask a Slack Org Owner or Org Admin to remove the workspace from the org-wide installation before you uninstall. To keep the data, leave the workspace's own installation in place.